**Q: Which plan do I need for skill and plugin scanning, and is it only for the Claude chat app?**

Skill and plugin scanning, the feature that automatically checks third-party skills and plugins for malicious content when they're uploaded or edited, is available on Enterprise plans. It isn't limited to one surface: it works in Claude, in Claude Cowork, and in Enterprise plugin marketplaces. Some Enterprise organizations are still excluded. Those using customer-managed encryption keys (CMEK), zero data retention (ZDR), or HIPAA configurations install skills and plugins without the added scan.